# Troubleshooting: External Researcher Access Program applications and credits

Anthropic's External Researcher Access Program grants free API credits for AI safety and alignment research. The entries below cover situations that applicants and participants may run into.

**Symptom: an application was submitted and nothing has come back.**
First check the calendar. Submissions are evaluated once a month, on the first Monday, so a recent application may not have been reviewed yet. If that date has passed, keep in mind that Anthropic does not reply individually to submissions it has not approved, because it sometimes receives thousands of applications in one week. Anthropic may also reject a submission for any reason, and it cannot explain its decision to each applicant.

**Symptom: the project cannot wait for the next review.**
Purchase API credits to cover the gap. The monthly schedule does not block an applicant from paying for usage while the application is pending.

**Symptom: the credits make no difference in the Claude web app.**
This is expected. The award applies to API use only, so the research needs to run through the API in order to draw on the credits.

**Symptom: the credits suddenly ran out just before a major conference.**
An issue like this, which needs an urgent response, can be sent to researcheraccess@anthropic.com. Read the program's FAQ in the Claude Help Center before writing, since Anthropic will not respond to a question that the FAQ already answers.